A staff attorney at a furniture maker has a freelance designer's consulting agreement on her desk and wants to know whether the company will own the chair designs it pays for. The `ip-clause-review` skill is built for this kind of question. It belongs to the ip-legal plugin, also called the IP Counsel plugin, in Anthropic's GitHub repository anthropics/claude-for-legal. The skill reviews the intellectual property clauses of an agreement: assignment, ownership, license grants, warranties and indemnities. Its description says to use it for IP terms in employment, consulting, SOW (statement of work), vendor or licensing agreements, when someone asks to check assignment language or license scope, or when an agreement with IP provisions is pasted or attached. Her consulting agreement fits on two counts, by its type and by her question about ownership. The plugin treats every output as a draft for attorney review, not a legal conclusion.